**How sensitive details are filtered from chats shared to improve Claude**

When a person on Claude Free, Pro or Max, or using Claude Code through one of those accounts, lets Anthropic use their chats or coding sessions to improve Claude, Anthropic works to filter out or obfuscate sensitive data in that material. It does this with dedicated tools and processes. Those tools and processes are derived from Anthropic's research on privacy-preserving analysis tools, known as Clio (anthropic.com/research/clio).